**Once a conversation has moved past its video-encoding step, can I slim down later requests by leaving that tool's schema out?**

Not if you answered one of its calls asynchronously, meaning with a `tool_result` whose `status` was `"running"`. The Messages API then requires that tool's definition in every later request of the same conversation, and the requirement continues after the call has ended. A request without the definition returns a 400 error.

If what you want is for Claude to stop calling the encoder, leave the definition in place and withdraw the custom tool with a `tool_removal` block. That block belongs to mid-conversation tool changes, a feature in beta. On a model that doesn't have the feature, answer further calls with a `failed` result saying that the tool is no longer available.